Hana writes firmware, and her team's code lives on a company git server rather than GitHub. She wants Claude to fix a login bug on the team's own machines while she works on something else.

Her organization has a Claude Code self-hosted environment, which runs cloud sessions on runners inside its network and is in public beta on Team and Enterprise plans. For a repository outside GitHub, the session starts from her terminal, in a checkout of that repository. Signed in to claude.ai, she runs `claude -p` with `--environment` and the environment's `ccpool_...` ID:

```bash
claude -p "Fix the login bug" --environment ccpool_abc123 --output-format json
```

Once the session is created, the command prints one line of JSON starting with `{"ok":true`. Hana reviews and merges the branches that sessions push on her own git host.